**Can I manage Claude Tag with Terraform from a regular Claude account, and do I have to set a beta header myself?**

You need a Claude Enterprise organization. The Anthropic Terraform provider manages Claude Tag through the Claude Tag API, which is in beta and available only to Claude Enterprise organizations.

The header is handled for you: the provider sends `experimental-claude-tag-2026-10-21` itself, so nothing in your Terraform configuration has to mention it.

Going through Terraform doesn't exempt you from the API's own rules, though. The Claude Tag API's setting values, rate limits, and error codes apply to what the provider does on your behalf, so a value the API doesn't accept is still invalid when it comes from a Terraform file.